MYOB is one of the ledgers that the cash-flow-snapshot skill, in Anthropic's small-business plugin, can draw on. For MYOB shops it supplies the AR (accounts receivable) and AP (accounts payable) legs of the forecast. The connection is read-only, and MYOB holds no bank or cash balances at all. The skill therefore tells Claude never to source an opening balance from it.